The request body of `POST /api/v2/statements` in the Snowflake SQL API v2 requires `statement`: one SQL statement, or several separated by `;` with `MULTI_STATEMENT_COUNT`. The snowflake-api skill in Anthropic's claude-tag-plugins repository also lists `timeout`, `bindings` (a 1-indexed, string-keyed map of `{type, value}`), `parameters` (session parameters, all values strings), and `database`, `schema`, `warehouse` and `role`. Those four context fields fall back to the user's defaults and are case-sensitive only if the object was created with a quoted lowercase name.

```json
{
  "statement": "SELECT ...",
  "timeout": 45,
  "database": "MY_DB",
  "schema": "PUBLIC",
  "warehouse": "MY_WH",
  "role": "ANALYST",
  "bindings": { "1": {"type": "TEXT", "value": "abc"} }
}
```